# Code review: an OAuth client secret helper for Claude Desktop on 3P

A colleague submitted this script for `oauth.clientSecretHelper` in a `managedMcpServers` entry of Claude Desktop on 3P (third-party). Using a helper is the right call for a non-Google secret, because the Admin Console stores only a Google Desktop-app secret (GOCSPX-…) in `oauth.clientSecret`, and the helper takes priority over that field.

```sh
#!/bin/sh
echo "Fetching secret..."
read -r passphrase
secret=$(cat /etc/example/$CLAUDE_CODE_MCP_SERVER_NAME)
printf '{"clientSecret": "%s", "ok": true}' "$secret"
```

**Output.** Standard output must be exactly `{"clientSecret": "…"}`. The `echo` line and the `ok` key would each stop the server from connecting.

**Prompting.** The helper runs with no arguments on every connection and on every background sign-in renewal, so `read` has to go. The script must also exit with code `0` within 30 seconds.

**The variable.** `CLAUDE_CODE_MCP_SERVER_NAME` normally holds the entry's `name`, which lets one script serve several servers. Here it is unquoted and handed to `cat`. Double-quote it, compare it with expected names, and keep it out of other commands.

```sh
#!/bin/sh
case "$CLAUDE_CODE_MCP_SERVER_NAME" in
  tracker) secret=$(cat /etc/example/tracker) || exit 1 ;;
  *) exit 1 ;;
esac
printf '{"clientSecret": "%s"}' "$secret"
```

**Delivery.** If a bootstrap server delivers the helper value, it applies only after the user approves it, unless machine-scoped device management set that server's address. The `trustBootstrapDelivery` key overrides that default. Values from an MDM profile, the local configuration file or the Enterprise Admin Console need no approval.